The `cmek` body parameter of Update Google-Managed Data Controls, a beta Claude API endpoint, sets a user profile's customer-managed encryption key control for Claude on Google Cloud's Agent Platform. It accepts two shapes. `BetaGoogleManagedCMEKEnabledParams`, with `type` `"enabled"`, turns the control on or changes its keys while it is on. `BetaGoogleManagedCMEKDisabledParams`, with `type` `"disabled"`, turns the control off and removes every region's key:

```json
{"cmek": {"type": "disabled"}}
```

Leaving `cmek` out of the request keeps the control as it is.